Rafael had silenced most shell prompts by turning on the sandbox and setting `sandbox.autoAllowBashIfSandboxed` to `true`. When he asks Claude Code to map out a database migration before touching anything, the prompts return, even for commands that merely look at files.

He is in plan mode, where Claude Code doesn't let the sandbox replace the prompt. What happens next depends on his ask rules:

* **No ask rule:** the built-in read-only commands still run unprompted, and every other shell command follows the regular permission flow while planning continues.
* **A bare `Bash` ask rule:** each Bash command prompts, sandboxed read-only commands included, exactly as it would outside sandboxing.

Rafael's settings contain the bare `Bash` ask rule, which accounts for the prompts on read-only commands. Removing it lets the built-in read-only set run quietly during planning.